**Q: If a token's signature verifies against my own authorization server, my MCP server can trust it, correct? All our services use `api` as the audience anyway.**

Both parts need to change. A valid signature isn't sufficient, because a correctly signed token from your authorization server might be meant for another service. A protected Model Context Protocol (MCP) server must always validate the token's audience, the `aud` value that names who the token is for.

Compare the audience exactly with one of these:

- your MCP server's URL, or
- an identifier that the authorization server uses for this server only.

A value that several servers share, such as `api`, shouldn't be accepted.